A backend developer who runs several Claude sessions at once wants a lamp and a tiny screen that tell him whether Claude is busy, stuck or idle. The heartbeat snapshot of the Hardware Buddy BLE Protocol, a JSON object that the Claude desktop apps send over Bluetooth LE, carries what he needs. An excerpt:

```json
{
  "total": 3,
  "running": 1,
  "waiting": 1,
  "msg": "approve: Bash",
  "entries": ["10:42 git push", "10:41 yarn test", "10:39 reading file..."]
}
```

`total` counts all sessions, `running` counts those actively generating, and `waiting` counts those blocked on a permission prompt. `msg` is a one-line summary suited to a small display, and `entries` holds recent transcript lines, newest first, capped to a few. For the lamp, `running > 0` means at least one session is generating, `waiting > 0` means a permission prompt is blocking, and `total == 0` means nothing is open.